Anthropic's Founder's Playbook, a guide to building an AI-native startup, names a first step for scaling technical operations into enterprise-grade infrastructure: converting institutional knowledge into a system that scales. For this step it tells Scale-stage founders to use Claude to draft and maintain the written infrastructure that enterprise procurement expects to see. The examples it gives are product documentation, support playbooks and SLAs (service-level agreements).